A records manager at an organization running Claude Code under the HIPAA configuration learns that one engineer has raised his own setting so old sessions stay on his laptop much longer than the records policy permits. She had assumed the configuration would cap that number.

It doesn't: the HIPAA configuration places no limit on `cleanupPeriodDays`, the Claude Code setting for how many days a computer keeps session data, so a developer can raise it in their own settings. The remedy is to set it in managed settings, where Claude Code ignores the developer's value.

```json
{
  "cleanupPeriodDays": 30
}
```

The number should be however many days the organization's records policy lets a computer keep session data; 30 is only the sample value. Once it is deployed this way, every computer deletes old session data after the same number of days.